Create, get, update and delete are the verbs in four tool names: `listening_create_search`, `listening_get_search`, `listening_update_search` and `listening_delete_search`. Two more names use list: `listening_list_searches` and `listening_list_filter_sets`. Together these six are the listening tools of the Meltwater MCP server, a Claude marketplace plugin that connects AI tools to Meltwater's media and social intelligence for active Meltwater subscribers.